Requests to Claude Managed Agents carry a beta header, and in C# the SDK method attaches it. Application code passes only the request parameters, as the session call below shows: there is no header argument anywhere in it. This holds for the Managed Agents methods as a group, whether they deal with agents, environments or sessions, and that group is found under the `client.Beta` property of the SDK client.

```csharp
using Anthropic.Models.Beta.Sessions;

var session = await client.Beta.Sessions.Create(new()
{
    Agent = agent.ID,
    EnvironmentID = environment.ID,
    AsyncTools = new BetaManagedAgentsSessionAsyncToolsEnabledParams(),
});
```